**Q: Claude Cookbooks intro: what goes in it, and how long is each piece?**

The cookbook-audit style guide in anthropics/claude-cookbooks lists four elements for a notebook's introduction, in this order:

1. A hook with the problem, in 1-2 sentences.
2. Why it matters, in 1-2 sentences.
3. What the reader will be able to do, as 2-4 bullet points that serve as learning objectives.
4. Optionally, what this unlocks, in one sentence on broader applications.

Only the last element is marked optional. The order reflects the guide's stated purpose for an introduction, which is to frame the notebook around the problem being solved and the value delivered.